**Is agent view in Claude Code limited to Enterprise customers?**

No. When Anthropic released agent view on May 11, 2026, it made the feature available as a Research Preview on Pro, Max, Ultra, Team, Enterprise and Claude API plans. Agent view is the CLI screen that manages all your Claude Code sessions in one place, and it is opt-in. To turn it on, run:

```
claude agents
```

Usual rate limits apply, which is worth keeping in mind if you plan to run many sessions in parallel.